**Routines in Claude Code: what they are and what they replace**

Anthropic introduced routines in Claude Code on April 14, 2026, as a research preview. A routine is a Claude Code automation that is configured once. The configuration includes a prompt that says what to do, a repo to work in, and connectors. After that single setup, the routine can be started in three ways: on a schedule, from an API call, or in response to an event.

The place where a routine runs matters as much as the trigger. Routines execute on Claude Code's web infrastructure, so nothing depends on the user's laptop being open. A routine set for the middle of the night runs whether or not the developer's machine is on.

Anthropic described the feature against the way developers had been working until then. By its account, developers were already using Claude Code to automate the software development cycle, but they had to manage the surrounding pieces themselves: cron jobs, infrastructure, and additional tooling such as MCP servers. Routines ship with access to the user's repos and connectors, which lets a developer package an automation and set it to run on a schedule or a trigger.

Anthropic gave this prompt as an example of a routine that runs on a schedule:

```
Every night at 2am: pull the top bug from Linear, attempt a fix, and open a draft PR.
```

The prompt names the time, the place to find the work, and the expected result. The hosting for that nightly run comes from Claude Code's web infrastructure.